**Q: My understanding is that adding MCP interceptors would mean editing every server our platform team runs. We have a lot of them. Is that right?**

Avoiding exactly that is one of the stated goals. The Model Context Protocol (MCP) Interceptors Working Group's charter (2026-04-21) lists, among its success criteria, a common interceptor sidecar runtime that lets platform teams deploy interceptors while leaving individual MCP servers unmodified. Interceptors are a proposed MCP primitive of two kinds: validators return pass/fail decisions, and mutators transform context payloads. A schema validation interceptor, for example, is one of the group's sample interceptors. Keep the status in mind, though: the charter marked the sidecar runtime as Ideating, with its champion TBD and no target date, so it was an aim and not a delivered tool.